**Two of my workers update the same thing through the Claude API, and now and then one gets a 409. Is my JSON bad?**

The 409 isn't about formatting, which the Claude API reports as a 400 `invalid_request_error`. A 409 `conflict_error` says your request clashes with the current state of a resource. Concurrent modification is one example, and it matches your two-worker setup. Another example is submitting a value that has to be unique when that value is already in use.

Resolve the conflict first, and retry the request afterward. For a uniqueness clash, that could mean picking a different value. Note that the SDK includes 409 among the statuses it retries when the response has no `x-should-retry` header.